**Q: Years of running this network, and it accepts no incoming connections from outside ranges, Anthropic's included. Does any Claude feature still let it call the MCP server behind that wall?**

MCP tunnels cover that case. One of the conditions they're meant for is a network that can't allow inbound traffic from Anthropic's IP addresses. The tunnel gives Claude a path to the Model Context Protocol (MCP) server inside your network, and its connections start on your side, so no inbound firewall rule has to be added.

Which version you need depends on where Claude will use the server. For apps and agents built with the Messages API or Managed Agents, request access to the Claude Platform research preview. For members working in claude.ai, ask your Anthropic account team about Claude Enterprise.